**Which multi-agent orchestration types work for a Managed Agents agent on Amazon Bedrock?**

Only one: `coordinator`. The Anthropic Terraform provider's `anthropic_beta_bedrock_agent` resource has an optional `multiagent` argument that holds the multiagent orchestration configuration. Amazon Bedrock supports the `coordinator` type alone, and a request that uses any other type fails with a 400 error.

In Terraform the type appears as the key of a nested object, which contains an `agents` list:

```terraform
multiagent = { coordinator = { agents = [{ self = {} }] } }
```

The argument can be left out entirely, since the resource's required arguments are `execution_identity`, `model` and `name`.